**Questions and answers on Sam Jiang's agent memory workshop at Code with Claude**

*Which Code with Claude workshop covers agent memory across sessions?*
The workshop is titled "Agents that remember." Anthropic's Sam Jiang leads it.

*How long is it, and where does it fall in the day?*
It lasts 45 minutes and is scheduled for 12:00 – 12:45. Earlier workshops on the same agenda are "How we Claude Code" with Jason Schwartz (10:00 – 10:45) and "Ship your first Managed Agent" with Koki Yoshida (11:00 – 11:45), both from Anthropic.

*Why would an agent need added memory?*
The premise of the workshop is that closing a session costs an agent everything it learned, and that this loss recurs each time a session is closed.

*What role does Dreaming play?*
Dreaming is what attendees use to consolidate an agent's past transcripts. The workshop description says it serves to "batch-consolidate past transcripts into structured recall."

*Does Dreaming come first in the exercise?*
No. Attendees begin by wiring persistent memory onto a Claude agent, and Dreaming follows as the second step.

*What should an attendee have at the end?*
The description states the outcome this way: "By the end of the 45 minutes, you'll have an agent that remembers across sessions and you'll know how to set this up for your own agents." The stated result therefore covers both an agent with cross-session memory and the knowledge to repeat the setup on agents the attendee already owns.